**Q: Subject line format in the firm reminder sample for invoice-chase?**

In the invoice-chase skill of Anthropic's Small Business plugin, the sample firm reminder (firm-reminder.md) opens its subject line with "Past due notice", then gives three details in order: the invoice number, the amount owed and the number of days overdue. The sample, written for a made-up repeat late payer called Smith LLC, reads:

```
Past due notice: Invoice #1038 — USD 450 (47 days overdue)
```

The invoice number and amount follow the colon, and the days overdue sit in parentheses at the end. The same three details appear again in the first sentence of the email body.